A market-analysis firm's developer has two files to use with the Claude API: a PDF report to upload, and a text prompt that she keeps pasting into commands by hand. She is unsure whether both paths are written alike.

They differ in the `ant` CLI. A flag designed to take a file path accepts the bare path:

```bash
ant files upload --file ./report.pdf
```

A string-valued field in a stdin document needs a marker to show that the file's contents are wanted. She prefixes the path with `@` and puts quotes around it:

```bash
ant beta:agents create \
  --name "Researcher" --model '{id: claude-opus-5-6}' <<'YAML'
system: "@./prompts/researcher.txt"
YAML
```

The beta agent's `system` field receives the text of the file. The same quoted `@` form works inside a structured flag value, such as the object given to `--message`.